**Our users click join in our Zoom Meeting SDK Web app and then sit waiting for ages. What can we do to speed that up?**

The troubleshooting guide in the partner-built Zoom plugin (anthropics/knowledge-work-plugins) names three causes of slow join time. If the WebAssembly (WASM) files aren't preloaded, call these two methods early, before the user clicks join:

```javascript
ZoomMtg.preLoadWasm();
ZoomMtg.prepareWebSDK();
```

When network latency is the problem, use the China CDN for users in China, or self-host the assets with `assetPath`. For a large bundle, the guide recommends code splitting and lazy loading the SDK.